**Getting back to an earlier chat in Claude Desktop**

*Claude turned up an old conversation of mine while helping with something else, and I'd like to reread the whole thing. Do I have to hunt for it myself?*

Not if your organization deploys Claude Desktop with its own model provider. In that setup, Claude can link to your earlier chats. While you're in a chat or task on your computer, ask for a link to the chat that Claude found, for example: "Give me a link to that chat." Select the link, and the earlier chat opens.

The request works for a chat that Claude has found, and from a chat or task on your computer.